**Q: What sort of help do the Zoom plugin's skills actually want from outside contributors?**

The contribution guide for the Zoom plugin in anthropics/knowledge-work-plugins lists three kinds of contribution. The first is reporting issues: documentation errors or outdated information, missing use cases or scenarios, and incorrect code examples. The second is improving documentation, which covers fixing typos, clarifying explanations, adding code examples that are missing, and updating content for new SDK versions. The third is adding new skills, whether for new use cases, new platform coverage or new integration patterns. A report that a code example is wrong therefore counts as a contribution, just as a new skill does.